**Q: First time writing an MCP server with event polling. What should my reply to a poll look like, especially when nothing has happened?**

Under SEP-3415 (Final, created 2026-10-05), the MCP Events extension's `events/poll` response contains `resultType: "complete"`, an `events` array, a response-level `cursor`, `truncated`, `hasMore` and `nextPollMs`. Each occurrence in the array has `eventId`, `name`, `timestamp` and `data`. With nothing to report, return an empty `events` array. That is the common case, so it should be cheap to serve.

```json
{
  "resultType": "complete",
  "events": [],
  "cursor": "historyId_99842",
  "truncated": false,
  "hasMore": false,
  "nextPollMs": 30000
}
```

The cursor sits on the response, not on individual events. Check the current MCP specification for changes made after the SEP was finalized.